`CreateZoomVideoSDKObj()` is the first SDK call in the Zoom plugin's Windows example for the Zoom Video SDK. It returns an `IZoomVideoSDK*`, which the example stores in the global `g_sdk`. The code next fills a `ZoomVideoSDKInitParams` struct and hands it to `initialize(params)`. Initialization has succeeded when the returned `ZoomVideoSDKErrors` value equals `ZoomVideoSDKErrors_Success`.

```cpp
g_sdk = CreateZoomVideoSDKObj();

ZoomVideoSDKInitParams params;
params.domain = L"https://zoom.us";

ZoomVideoSDKErrors err = g_sdk->initialize(params);
if (err != ZoomVideoSDKErrors_Success) {
    return false;
}
```

The excerpt shows only one of the fields that the example sets.